**Too many requests to the Claude API: what gets thrown**

Sending too many requests to the Claude API produces status 429, and the usual reaction is to pause and try again (a spend-cap 429 is the exception and should not be retried). Which class carries that signal depends on the Anthropic SDK language. C# developers catch `AnthropicRateLimitException`. In PHP and Java the clause names `RateLimitException`. Ruby, TypeScript and Python code looks for `RateLimitError`.